**A tutoring bot that shows its working: second prompt or built-in option?**

*Q: I run a math tutoring app on the Claude API. Students want to see the steps behind an answer, so I was going to send a follow-up request asking Claude to explain itself. Is there something built in?*

There is. Claude's thinking, the reasoning it does before answering, can be streamed as a summary that appears ahead of the answer in the same response. You turn this on by setting `display` to `"summarized"` inside the `thinking` parameter. In the Python SDK with Claude Opus 5.6, that argument looks like this:

```python
thinking={"type": "adaptive", "display": "summarized"}
```

Students get a summary of the reasoning first and the answer after it. Claude can skip thinking on a request, though, and the stream then starts with text.